**The button is missing, and the workaround is a trap**

A developer at a grocery-delivery subsidiary wants to connect her team's Azure subscription, but her page has nothing to click. She notices that another organization she belongs to might show the button, and considers doing the job from there.

Claude Platform's Verification Portal is showing her “You have view-only access here”. With that message, the page offers her no **Link account** button. Switching organizations to get one is a mistake, because she can't move the link afterward.

She has two proper routes. One is to ask someone who is an admin of all the organizations linked to hers in the portal to link the account. The other is to contact Anthropic support, giving her organization's name, the account's ID and the exact message. The same advice holds for AWS accounts and Google Cloud projects.